**Is it worth learning the raw JSON of a Claude tool call?**

*When would I actually need to look at the request and response bodies of the Claude Messages API during tool use?*

Two situations call for it. One is calling the Claude API without an SDK, where the bodies you send and receive are what you work with directly. The other is debugging, when you want to check what your code really sends. A tool loop is the exchange in which Claude asks for a tool, your code returns the result, and Claude answers. A single tool call involves two requests and two responses, so reading all four bodies field by field shows you how your second request was assembled from the first response.